**Static prefix of the Cost Optimization claims agent**

The static prefix of the claims-adjuster agent in the Claude Cookbook's "Cost Optimization on the Claude API" guide (August 9, 2026) is its system prompt plus its tool definitions. It measured 13,027 tokens when counted with `client.messages.count_tokens` in the Anthropic Python SDK. The two parts were very uneven. The system prompt ran to 30,395 characters because it embedded the full underwriting manual of Acme Insurance, a fictional auto insurer. The 12 tool definitions took only 3,342 characters once serialized as JSON.